**Why tool-based UI arrives in steps**

Turning UI components into tool calls costs streaming granularity. The server holds each top-level argument until it can be validated, so the parts of a component reach the screen in steps, even when streaming is enabled, and perceived latency suffers. A team that wants token-by-token output can skip that buffering, at the price of losing the server-side schema guarantee. According to Anthropic's "A guide to the anatomy of effective commerce agents," the way to do so is one setting on the tool definition:

```
eager_input_streaming: true
```